One hook, `register.tsx`, is the only component shown under "What's included" for a Claude marketplace plugin that displays a repository's Git history live next to the chat. The listing names the file and gives its type as Hook. The plugin that includes it is Branchline, found at claude.com/marketplace/plugins/branchline.